`QtVideoWidget::paintEvent` draws the stored video frame in the Linux Qt example of the Zoom plugin's SDK wrappers guide (anthropics/knowledge-work-plugins). It locks the mutex and, if the frame is not null, scales it to the widget's size with the aspect ratio kept, centers it and paints it.

```cpp
void QtVideoWidget::paintEvent(QPaintEvent* event) {
    QPainter painter(this);
    QMutexLocker lock(&m_mutex);
    
    if (!m_currentFrame.isNull()) {
        // Scale to fit with aspect ratio
        QImage scaled = m_currentFrame.scaled(
            size(), Qt::KeepAspectRatio, Qt::SmoothTransformation);
        
        // Center the image
        int x = (width() - scaled.width()) / 2;
        int y = (height() - scaled.height()) / 2;
        painter.drawImage(x, y, scaled);
    }
}
```